Keep an untouched copy of the prompt, the tool definitions and any thinking blocks until you know whether Claude refused the request. A retry that regenerates the prompt with slightly different text, or sends a shorter tool list, is no longer an exact repeat of the refused request. An exact repeat of those three parts is what fallback credit demands. This Messages API beta bills a retry on another model more cheaply when the retry sends the refusal's `fallback_credit_token` and matches the original.